**Dialogue: two engineers read the "Custom tier" label in the Claude Console**

Priya had just set up Claude Models on Google Cloud (Anthropic managed) and opened the Rate limits page at `platform.claude.com/spending/rate-limits`, where the Claude Console lists an organization's usage tier and current limits.

**Priya:** It says Custom tier. Custom organizations have no monthly spend cap, and they arrange limits with an account team. So we can't be cut off for spending?

**Tom:** That describes organizations that really are on Custom. On this platform the page shows **Custom tier** for every organization, whatever its usage tier. Claude Platform on AWS does the same.

**Priya:** Then which cap applies to us?

**Tom:** The cap for our real tier. The monthly caps hold on both of those platforms despite the label. Start is $500 USD, Build is $1,000 USD and Scale is $200,000 USD. Each figure is the most the organization can spend on the API in a calendar month.

**Priya:** Is everything about the cap identical to the direct Claude API?

**Tom:** The amounts carry over, but some things work differently by platform, such as how spend is counted and how you raise the cap. We need the Google Cloud (Anthropic managed) specifics for those.

**Priya:** Our other team is considering Claude Platform on AWS. Do they get different rate limits?

**Tom:** The standard Claude API rate limits apply to Claude Platform on AWS, although billing and limit management differ there. Tell them that fast mode is not available on Claude Platform on AWS, in case their plan depends on it.